next-steps, the community plugin that suggests follow-up prompts after each turn, stops at drafting. Its README states the rule in one line: "The plugin never submits a prompt on its own." Choosing a suggestion only fills the prompt box with that text as a draft. The user is free to edit it, and nothing is sent until the user presses Enter.